**`Content-Type` and `anthropic-version` across telemetry update routes**

`Content-Type: application/json` and `anthropic-version: 2026-10-21` are the two headers common to every curl example for Update a Telemetry Destination. The first marks the body as JSON, and the second names the API version. They appear with identical values in the direct Claude API example, the Claude Platform on AWS example and the Google Cloud (Anthropic managed) example:

```bash
-H 'Content-Type: application/json' \
-H 'anthropic-version: 2026-10-21'
```

The endpoint lists `anthropic-version` as an optional string header.